**`/mcp` and plugin servers in Claude Code**

`/mcp` in Claude Code lists plugin-provided Model Context Protocol (MCP) servers, with indicators marking them as coming from plugins. It can also toggle an installed plugin server off, which keeps Claude Code from connecting to that server while the plugin remains installed. What `/mcp` commands do not do is add or remove these servers. A plugin's servers arrive when the plugin is installed and go away when it is uninstalled.